**Spans and traces for Claude requests**

When a Claude request is slow or expensive, the response alone does not say where the time and tokens went. OpenTelemetry (OTel) tracing answers that question with spans. A span is one timed step, and it carries a name, a kind, a status and a set of key-value attributes. Spans that share a trace ID form a tree, and that tree is called a trace.

Two producers contribute spans for a Claude request. The Claude SDK emits spans inside your own process. The Claude API emits spans on Anthropic's side for the work done inside each request; these server-side spans exist on the Claude API only. As of the Claude Cookbook tracing notebook published on October 13, 2026, both halves are in beta, so span names and attributes can change between versions.

A request header named `traceparent` joins the two halves. The SDK tags every request with it, and the Claude API reads it and parents its own span under the SDK's span. The outcome is a single trace in which SDK spans and API spans appear next to the spans your application already records, such as those for its handlers and database calls.

The two producers also share a vocabulary. SDK spans and API spans both follow the OpenTelemetry GenAI semantic conventions, whose attribute names begin with `gen_ai.`. An observability backend that understands `gen_ai.*` attributes renders models, token counts and messages with no custom mapping. Span names and attributes are the same across the official Claude SDKs, so what you learn from reading spans in Python carries over to the other official SDKs.